**What's the damage if my read-and-delete compliance key leaks?**

*My service searches files through the Claude Compliance API and sometimes removes them. One Compliance Access Key does both today.*

Whoever obtains that key can destroy data as well as read it. The `delete:compliance_user_data` scope permanently deletes user chats, files, projects, and code artifacts.

Split the work across two Compliance Access Keys with separate scopes: one that reads, with `read:compliance_user_data`, and one that holds `delete:compliance_user_data`. A leaked read key then cannot delete anything. Scopes are fixed at creation, so create the two new keys and then delete the combined one.

Tools that never delete shouldn't hold the delete scope at all. An eDiscovery tool that only reads chats and files, for example, has no need for it.